Dmitri co-founded a studio that writes training manuals. He has found passages from one manual being used by someone on Claude and has drafted a complaint that names the manual and the location of the material. He has not said anything about whether the use was permitted, since he considers that obvious.

Anthropic requires him to say it. A written copyright infringement claim to Anthropic must include a statement by the claimant that they have a good-faith belief that the disputed use is not authorized by the copyright owner, its agent, or the law. All three possible sources of authorization are part of the statement.

Dmitri might write: "I have a good-faith belief that the disputed use is not authorized by the copyright owner, its agent, or the law." This is separate from the accuracy statement made under penalty of perjury, which is also required.